**Clearing all build state in the long-horizon coding agent demo**

A full reset of Anthropic's re:Invent 2025 coding agent demo (the archived riv2025-long-horizon-coding-agent-demo repository) touches both GitHub and AWS. On the GitHub side, the local and remote `agent-runtime` branch and every open `agent-building` issue are deleted. In AWS, the S3 buckets are emptied, the CloudFront caches are invalidated, and the SSM Parameter Store entries `/claude-code/infra/deploy-state`, `/claude-code/session-id` and `/claude-code/current-issue` are removed. One Make target does all of this:

```bash
make reset
```